**`encrypted_content` in advisor results**

`encrypted_content` holds the advice of an encrypting advisor, such as Claude Opus 5.6, in the Claude API's beta advisor tool, where the advisor is the model that guides the request's model. A developer cannot read this field and can only replay it. Because the payload is there, code that always reads `.text` from the result gets nothing. Replay in a multi-turn conversation means appending the full `response.content`, with its `advisor_tool_result` blocks, to `messages` for the next turn. In Python:

```python
messages.append({"role": "assistant", "content": response.content})
```